**Q: I saved my agent definitions to `agents.json` and ran `claude --agents agents.json`. It refuses. Doesn't the flag take a file?**

Only under one condition. Claude Code's `--agents` flag takes a JSON object, and it accepts a file path only together with `--print` (short form `-p`). Without that flag, a path fails with:

```
Error: --agents takes a JSON object, or a file path only with --print (-p)
```

Either pass the JSON object itself as the value of `--agents`, or add `--print` so that the path is allowed:

```
claude --print --agents agents.json
```

Two related errors can follow. `Error: --agents file not found` means Claude Code couldn't find the file at that path, and `Error: Invalid --agents configuration:` means the configuration you supplied isn't valid.